**Identity provider-issued assertions: finding the user**

An identity provider-issued assertion in Enterprise Managed Auth for Claude connectors is a JWT that the customer's identity provider signs under its own issuer URL. The connector's authorization server finds the user for it by the `iss` and `sub` claims together. This works because the Identity Assertion JWT Authorization Grant (ID-JAG) format requires `sub` to match the subject that the product receives when the same user signs in through SSO. Enterprise Managed Auth is available on Claude Team and Enterprise plans.